Impersonating a federated workload on the Claude API takes only the ability to fetch its JWT-SVID, the identity token issued by Idira Secure Workload Access (SWA): whichever process can fetch it can make calls under that workload's identity. For Workload Identity Federation setups that obtain the token in code through a token provider, the protective step is to restrict which processes have access to the SWA Agent socket.